**Q: Claude Files API limits? Biggest single upload, and how much can we store overall?**

Two limits apply. A single file uploaded to the Files API can be at most 500 MB, and total storage is capped at 1 TB per organization.

The first number is checked against one file, so a 600 MB file is too large even when your storage is empty. The second covers everything your organization has stored. Files persist until they are deleted or reach an optional expiry, so an app that uploads steadily should track what it keeps against that 1 TB. In the TypeScript SDK, the object returned by `client.files.upload` reports the file's size in `size_bytes`.